Finding and verifying email addresses, enriching contact information, and discovering phone numbers are the tasks that one Claude marketplace plugin says its tools cover. The listing attributes these abilities to an integration with the Tomba.io API, which the plugin connects to as an MCP server. Its scope therefore reaches past email into phone and contact data. The plugin making this claim is the Tomba MCP Server.